**Fixed a typo in our Skill by uploading a new zip on claude.ai. Will our backend service, which calls the Claude API, pick that up?**

It won't. Custom Agent Skills (packaged instructions and resources built around a `SKILL.md` file) do not sync between surfaces. What you upload on claude.ai stays on claude.ai, so the Claude API needs its own upload through the Skills API (`/v1/skills` endpoints). The reverse holds too: a Skill uploaded through the API is not available on claude.ai. Claude Code is a third, independent location, because its Skills are directories on the filesystem, separate from both claude.ai and the API. To get the fix everywhere, manage and upload the Skill separately for each surface where you use it.